**Checking whether a Claude API feature is covered by a data arrangement**

To learn whether a particular Claude API feature falls under a special data handling arrangement, look it up in the feature eligibility table, which lists the API features that each arrangement covers. Anthropic has three such arrangements. One is HIPAA readiness. The other two are forms of zero data retention (ZDR): Enterprise Frontier Safeguards, abbreviated EFS ZDR and currently in beta, and legacy zero data retention, abbreviated Legacy ZDR.